Making software creation feel like holding a conversation is the goal behind a set of autonomous coding agents built with Claude. Working inside cloud-based development environments, the agents write the code, manage the databases, take care of deployment and debug problems, and no human needs to step in. The AI platform that created these agents is Emergent, an Anthropic customer.